**Q: I was browsing Anthropic's knowledge-work-plugins repo on GitHub and noticed a Zoom folder. Does it have anything on grabbing individual video frames in a Windows app?**

Yes. The partner-built Zoom plugin, a Claude plugin for planning, building and debugging Zoom integrations, includes a Windows Video SDK example titled "Raw Video Capture". It lives at `partner-built/zoom-plugin/skills/video-sdk/windows/examples/raw-video-capture.md` in the anthropics/knowledge-work-plugins repository. The example supplies C++ code for capturing raw YUV420 video frames from the Zoom Video SDK so that an application can process them itself. It includes a `RawVideoCapture` class, split into a header and an implementation file, that writes frames to disk. A session delegate then starts and stops that capture for each user.